**Cowork in Claude Desktop now asks before opening links from my live artifact. Can I quiet that? Also, can I flag a scheduled run to read later?**

Both features arrived in Claude Desktop v1.26832.0 (2026-08-06). That release added a confirmation in Cowork before a link in a live artifact opens in your browser. The confirmation has a "Don't ask again" option, which works per site, so choosing it for one site doesn't silence the prompt for others.

For scheduled tasks, the release added a ⋮ menu to each one in the sidebar. It includes Mark as unread, which applies to the task's latest run.